All of Aiko's data pipelines sign in to Snowflake with a private and public key pair. When her manager asks her to let Claude query the warehouse from the product team's channel, she starts generating another key pair out of habit, then finds nowhere in the form to put it.

The Snowflake connector in Claude Tag doesn't support key-pair authentication. It authenticates with a Snowflake programmatic access token, so that is the credential Aiko must create.

She generates one for the dedicated, read-only Snowflake user in Snowsight (Snowflake's web interface) under **Governance & security**, then **Users & roles**. The token goes into the field named **Claude's programmatic access token** in the connect form. Since such tokens expire after 15 days by default, she also plans how she will rotate it.